**Silence in the logs of a moving-company quote bot**

Quotes from a moving company's chatbot come from `claude-opus-5-6`, and one keeps failing. The developer turns the Anthropic TypeScript SDK up to its most talkative setting, passes in the app's pino logger, and still sees none of the detailed request lines.

A message has to pass two checks. The SDK's `logLevel` client option (default `'warn'`) decides what is sent to a custom logger. The logger then applies its own level, which can hide more. Pino's default is `"info"`, and that level hides debug messages, so a logger created without a level discards what the SDK handed over. Set both to debug:

```typescript
import pino from "pino";

const logger = pino({ level: "debug" });

const client = new Anthropic({
  logger: logger.child({ name: "Anthropic" }),
  logLevel: "debug"
});
```

Expect message text only once the lines appear, because pino doesn't print the headers and bodies.